**Q: Did Claude do anything for Custom Universe besides writing code?**

Yes. Claude Opus 4.8 built Custom Universe, the photo-to-3D-scene engine that placed third at the Claude Opus 4.8 Build Day hackathon, end to end, and it also operated the remote NVIDIA H100 that ran the model throughout the event. The team used Claude to research which models produced the right output. Claude also built the pipeline that brings phone-scanned objects, captured with Apple's RealityKit, into the web app. Mauricio Pereira described handing over that unfamiliar technology: "We asked Claude: add this to the pipeline." The team's advice to other builders was to use Claude to choose your tools, not just to write the code.